For an activity feed that reports each step without exposing reasoning, Claude Sonnet 5.6 can return just a summary of every progress update, meaning the notes it writes between tool calls. That mode is `"updates"`, and it works only with the beta header `thinking-display-updates-2026-08-18`:

```json
"thinking": { "type": "adaptive", "display": "updates" }
```

A developer who wants reasoning summaries as well as the updates picks `"summarized"`. Both values go in one Messages API thinking field, named `display`, or `display_` for Ruby and `Display` for C# and Go.